**Q: We allowlisted Anthropic's traffic on the WAF in front of our MCP server. Our auth server runs on another hostname with a different CDN. Does that one need anything? I assumed Claude only talks to the MCP host.**

Claude talks to both hosts. When a connector's authorization server is on a different host than its MCP server, OAuth discovery takes two rounds. Claude first gets the protected resource metadata from the MCP server. It then sends a second round of discovery requests to the host listed in `authorization_servers`. If that host sits behind a different CDN or WAF, it must also be reachable from Anthropic's egress range, the published outbound IP range that Claude's requests come from. Otherwise discovery fails, and Claude can report "Couldn't reach the MCP server."